Once an auction closes, the bidding assistant on a collectibles marketplace should no longer be able to place bids, though the buyer may keep chatting about shipping. The current code filters `place_bid` out of the `tools` array on the next request.

That filter changes something already sent. Under preserved thinking, the Claude API checks that the conversation before each replayed `thinking` block is unchanged, so the edit puts earlier reasoning at risk. The beta `inline-tools-2026-09-15` provides an append-only route. Leave `tools` exactly as the first request sent it, and append a `role: "system"` message containing a `tool_removal` block that names `place_bid` by reference. Earlier thinking keeps verifying because no earlier content moved. One placement rule to respect: a tool change can't go directly after a paused assistant turn.